You pushed to a GitHub pull request, but Claude's managed Code Review service kept its previous result while earlier findings remain open. Two actions start a new review: pushing a fix for an open Important finding, or resolving that finding's thread and pushing once more. Claude Approvals may reopen the thread, which leaves the check run's title unchanged on the following push. Then either push a fix or have someone whose resolve counts resolve it, and push again. The **Claude Code Review** check run labels this state **Code review not repeated — earlier findings still open**.